**`screenshot` compared with `zoom`**

`screenshot` is a computer toolset tool in the Claude API beta Messages reference, and it takes a screenshot of the screen. Its input type is `BetaComputerScreenshotInput`. It differs from the same toolset's `zoom` tool, which captures a specified rectangular region given in a `region` array of four numbers. The two tools' `tool_use` blocks differ in these fields:

```
input: BetaComputerScreenshotInput
name: "screenshot"

input: BetaComputerZoomInput
name: "zoom"
```